A customer support manager named Ingrid wants one place to review what happened on her team's Zoom calls: what was said, how people felt and who has tasks to do. Her developer has separate tools analysing sound, video and text, and asks how their outputs should come together.

An answer appears in the example AI pipeline architecture of the Zoom plugin's AI Integration guide (the partner-built plugin in Anthropic's knowledge-work-plugins repository). Three processing stages work on the meeting's real-time media streams: speech-to-text, face/OCR (optical character recognition) detection, and an NLP (natural language processing) pipeline. All three feed a single component called the Results Aggregator, which collects transcripts, sentiment and action items. The aggregated results then pass to the final step, labelled "Storage / Dashboard".

Following that layout, Ingrid's developer would connect each stage to the aggregator and send its combined output on to storage or a dashboard.